**When the organization limits trusted issuers**

At a regional bank, the central cloud team has set a Google Cloud organization policy that restricts which outside token issuers workload identity pools may trust. Dev, an engineer there, is preparing to let Claude in the company's Slack call Google Cloud APIs, and he wants to clear this obstacle before building anything.

A Claude Tag Google Cloud identity connection works by having Claude exchange a short-lived identity token at a workload identity pool, and those tokens come from one issuer:

```text
https://identity.anthropic.com/agents
```

If an organization policy restricts which issuers your workload identity pools may trust, this URL must be allowed first, before the connection is set up. Dev asks the central team to add it to the policy, and only then creates the pool and its provider.